**How should my collector record a 404 from the Compliance API's Security posture endpoint?**

Record it as "no result", never as zero failed controls, and don't retry at once. Every 404 `not_found_error` has the same body, shared with a nonexistent path, so you check causes yourself.

The `organization_id` may not be a UUID, or may name no organization, a deleted one, the parent, one under another parent, or one outside a single-organization key's coverage.

Availability may be the reason instead: the organization isn't on Claude Enterprise, Security posture isn't available to it (as with a Claude Console organization), the Security posture page is turned off, or the endpoint doesn't serve it. The availability check can also fail, after which a later request can succeed.